**Q: `claim()` handed me a `Query` right away, so the claim succeeded, yes? Also, where's the session ID? (`SpareProcess`, TypeScript Agent SDK)**

Not necessarily. `claim()` returns its `Query` synchronously, and the outcome arrives through the `claimed` promise on the `SpareProcess`, the alpha handle that `prewarm()` returns in SDK v0.3.282 or later.

Once Claude Code accepts the claim, `claimed` resolves with `cwd`, `sessionId`, an optional `parkedMs`, and `sdkMcpSettled`:

```typescript
const { cwd, sessionId } = await spare.claimed;
```

The promise rejects in three cases:

- Claude Code refuses the claim.
- The process exited or was closed first.
- The session is running without the `model` or `maxThinkingTokens` you asked for, in which case the message starts with `option_not_applied`.

Handle the last case separately, because there the session is running.